**`inputSchema` values for parameterless MCP tools**

`inputSchema` is the field of a Model Context Protocol (MCP) tool that holds its input schema. SEP-1613 (created 2025-10-06) lists four valid values for a tool that has no parameters:

- `true` accepts any input and is the most permissive.
- `{}` is equivalent to `true`.
- `{ "type": "object" }` accepts any object with any properties.
- `{ "type": "object", "additionalProperties": false }` accepts only the empty object `{}`.

The list reflects the design as accepted, and the current MCP specification is authoritative for present requirements.